**The four questions of the OpenShell prover**

NVIDIA OpenShell's gateway runs a prover over every network-policy change that a sandboxed agent proposes. According to the OpenShell v0.1.2 policy advisor guide, the prover answers four formal questions. A "yes" to any of them is a categorical finding of its own. Findings have no severity grade, and a single one blocks auto-approval.

The first, `link_local_reach`, asks whether the proposal grants reach to a link-local IP range (`169.254.0.0/16`, `fe80::/10`) or to a known metadata hostname such as `metadata.google.internal`. Cloud metadata endpoints like `169.254.169.254` live here and serve credentials regardless of what the sandbox itself holds, so the guide says never to propose this access.

The second, `l7_bypass_credentialed`, concerns binaries whose wire protocol cannot be inspected by the L7 (application-layer) proxy: `/usr/bin/git`, `/usr/lib/git-core/git-remote-http`, `/usr/bin/ssh` and `/usr/bin/nc`. It is raised when such a binary would reach a host where a sandbox credential is in scope. L7 scoping does not bound these protocols, which leaves the reviewer to decide whether the binary can be trusted with the credential.

The third, `credential_reach_expansion`, is raised when a binary gains credentialed reach to a (host, port) that it could not reach before. The reviewer confirms whether the binary should be able to authenticate to that host at all.

The fourth, `capability_expansion`, applies where a (binary, host, port) already had credentialed reach and the proposal adds a new HTTP method. The mutating methods PUT, POST, PATCH and DELETE are typical sources. The reviewer is shown the exact method added and judges whether it is part of the agent's task.